A nightly sync job at Ahmed's company matches Anthropic user records to its own customer database. After he upgraded the Ruby gem, the job could no longer find the customer ID or the sign-up date on each record.

Anthropic Ruby SDK 2.18.0, released on 2026-12-07, removed three fields from beta user profiles, and each has a replacement:

| Removed | Use instead |
| --- | --- |
| `trust_grants` (and its type) | `programs` |
| `external_id` | `external_user_details.reference_id` |
| `external_user_onboarded_at` | `external_user_details.onboarded_at` |

Ahmed's job should read the customer ID from `external_user_details.reference_id` and the onboarding time from `external_user_details.onboarded_at`. Because the type for `trust_grants` was removed along with the field, he should also search his code for references to that type and move that logic to `programs`.